**Usage** is a page in **Project settings** for a Claude Code project, the ongoing conversation in which Claude starts a thread for each task you send (Projects are in public beta on Pro, Max, Ultra, Team, and Enterprise plans). It breaks token use down by thread and also shows how much went to the project conversation, where Claude spends tokens of its own reading thread reports and deciding what to do next.